Response struct fields in the Anthropic Go SDK are ordinary values, never pointers or wrappers. A property that is `null` or missing therefore reads as the zero value of its type. With an illustrative `Animal` struct that has a string `Name` and int fields `Owners` and `Age`, the results look like this. `res.JSON.<Field>.Valid()` reports whether a value was really supplied.

```go
var res Animal
json.Unmarshal([]byte(`{"owners": 1, "name": null}`), &res)

res.Owners              // 1
res.Name                // ""
res.Age                 // 0
res.JSON.Owners.Valid() // true
res.JSON.Age.Valid()    // false
```